**Q: Merged my Claude Approvals classifier and the rule that names it. How do I see it answer something, and where do I look?**

Wait five minutes after the merge. Then open a pull request that isn't a draft and that changes a file matching the rule's `paths` patterns. The classifier, which is the question that a Claude model answers about the change, gets its own line in one of two places:

- Claude's comment on the pull request, under **Classifier results**
- The Claude Approvals check's summary, under **Advisory classifiers (not counted toward this verdict)**

Expect the line to read "no result recorded yet" at first, since a run takes time. Claude Approvals is in public beta for organizations on Team and Enterprise plans.